**Timeline: From the Chat Window to Claude Cowork**

Anthropic's article "Deploying agentic AI across the enterprise with Claude Cowork" describes how AI at work changed over a few years. The stages below follow Anthropic's account.

**A few years before 2026.** Using AI on the job meant typing into a chat window. A person asked a question and got an answer.

**2025.** Claude Code put an agent in the command line. Anthropic says that developers began handing it some of their most tedious and time-intensive workflows. These included parsing data, modernizing legacy systems and shipping features across codebases made up of multiple services, all with a connection to the company's most critical business systems.

**By April 2026.** Claude Cowork had brought that same capability to the desktop. Its audience is everyone else in a company. Anthropic names analysts, lawyers, account executives and marketers, and notes that the list goes further.

**April 29, 2026.** Anthropic published the article, which announced a guide to deploying Claude Cowork across a business function. The guide addresses where to start, how to structure a pilot, which use cases are common, and which practices drive adoption at scale.

**The six months of a rollout.** For an organization adopting Claude Cowork, the guide supplies a schedule of its own: a six-month roadmap that begins with champion teams and ends in organization-wide deployment. It also explains how to pick a first use case and how to structure a pilot evaluation.